**How to find and add StubHub in Claude**

StubHub appears among the plugins on the Claude marketplace, where it is offered for exploring live events from inside Claude. These steps cover locating it, checking what it includes and adding it.

1. Open claude.com/marketplace/plugins/stubhub. The page is headed StubHub, and its tagline reads "Find tickets on the World's Largest Ticket Marketplace."

2. Check whether the kind of event you want is among those the page names. Concerts, sports, theater, comedy and festivals are listed explicitly, and the page adds "and more." For scale, the page claims more than 50 million listings spread across 200+ countries.

3. Read the part of the page titled Tools. Three tool names appear there, in this order:

```
event_search
fetch_listings
highlight_listing
```

All three names are lowercase, with an underscore between the two words. The second ends in the plural "listings," while the third ends in the singular "listing."

4. Select the "Add to Claude" button, which opens in a new tab.

A person interested in a comedy show or a sports event, for example, would find both categories named on the page, would see the three tools in step 3, and would then use "Add to Claude" to start exploring live events directly from Claude.